**Q: We run a setup where one agent farms work out to others. What does that configuration look like when it comes back on a Bedrock session?**

In Claude Managed Agents on Amazon Bedrock (beta), the resolved multiagent orchestration configuration returned on a session has the type `BetaManagedAgentsBedrockSessionMultiagent`, which is a `BetaManagedAgentsBedrockSessionMultiagentCoordinator` object. It describes a coordinator topology, with full agent definitions for each roster member:

```
type: "coordinator"
agents: array of BetaManagedAgentsBedrockSessionRosterEntry
```

The `type` field is the literal `"coordinator"`. The `agents` array is the roster: it holds the full `agent` definitions that the coordinator may spawn as session threads.